**Earliest possible first word of the answer, thinking left on**

*Autocomplete-style help widget, Claude API, thinking enabled. Users only care about the reply. How do I get it started as early as I can without turning thinking off?*

Set the `display` field on the thinking configuration so that nothing readable streams during thinking. That choice can let the final text begin sooner.

Be clear about what moves. The model performs all of its thinking exactly as it would otherwise, so the thinking phase is not cut short. Only the start of the text that follows it can come earlier. Users will also see nothing from the API during that phase. Measure time to first text alongside time until anything is visible and time to finish, then run your eval to confirm the change.